**Three status-like events: which ones mean `break`?**

*Terminated, idle, error. My Python reader for self-hosted Claude Managed Agents breaks on all three. Too aggressive?*

Yes, in two places. Treat them like this:

- `session.status_terminated` ends the loop.
- `session.status_idle` ends it too, except when `stop_reason.type` is `requires_action`, which means that the session has paused for a tool call.
- `session.error` doesn't end it. The server can retry a failed model call and finish the turn, so print the message and keep reading.

```python
for event in stream:  # from client.beta.sessions.events.stream(session_id)
    match event.type:
        case "session.error":
            error_message = event.error.message if event.error else "unknown"
            print(f"\n[Error: {error_message}]")
        case "session.status_idle":
            if event.stop_reason.type != "requires_action":
                break
        case "session.status_terminated":
            break
```

Breaking on an error or on a `requires_action` pause can drop a reply that is still coming.